`bedrock-mantle` and `bedrock-runtime` are the two Amazon Bedrock integrations that a migration to Claude Platform on AWS can start from. Claude in Amazon Bedrock (`bedrock-mantle`) serves the Messages API at `/anthropic/v1/messages` on `bedrock-mantle.{region}.api.aws`, so its request bodies are already in the right format. Claude on Amazon Bedrock (`bedrock-runtime`) offers the InvokeModel and Converse APIs on `bedrock-runtime.{region}.amazonaws.com`. Code written for those two APIs needs its request and response shapes rewritten into the Messages API format.